Late on a Friday, a data analyst called Joaquín wants to check from his laptop terminal how big a batch of survey prompts is for Claude Opus 5.5 (`claude-opus-5-5`). His company uses Claude through Google Cloud (Google managed), and he is searching his notes for a key to paste into the command.

For Claude's Token Count API (beta reference), which counts a Message's tokens without creating it, the Google managed request signs in with a bearer token instead. The gcloud command-line tool prints that token from application default credentials, and the shell places it in the `Authorization` header:

```bash
-H "Authorization: Bearer $(gcloud auth application-default print-access-token)"
```

The double quotes let the shell run the `gcloud` command inside `$(...)`. Joaquín adds this line to his curl call to the `count-tokens:rawPredict` endpoint on `aiplatform.googleapis.com`.